Mei, an IT administrator, wanted Claude Code telemetry to show employee numbers, so she reused an existing key:

```bash
export OTEL_RESOURCE_ATTRIBUTES="user.id=emp-4821"
```

Her datapoints and events still show the original value.

`OTEL_RESOURCE_ATTRIBUTES` adds custom attributes to Claude Code's OpenTelemetry export, but `user.id` is a standard attribute, one that Claude Code sets itself. When a custom key collides with a standard one, the built-in value stays in datapoints and events. Mei gets her number through by choosing a key that Claude Code doesn't already set:

```bash
export OTEL_RESOURCE_ATTRIBUTES="employee.number=emp-4821"
```

The rule has exceptions: a custom value does replace `client.platform` and the repository attributes. Mei should also weigh the cost, because a per-employee value has high cardinality and increases metrics storage on datapoints. Setting `OTEL_METRICS_INCLUDE_RESOURCE_ATTRIBUTES=false` keeps custom attributes in the OTLP resource block only.